An online course company generates long study guides. The lead developer wants a stronger model to help decide how each guide is organized, but she doesn't want that model writing every paragraph.

The advisor tool (beta), a server-side tool in the Claude API, divides the work this way. Two models take part. The executor, the faster and lower-cost one, does most of the token generation. The advisor, the higher-intelligence one, is consulted for planning. In her product, the bulk of each guide comes from the executor, and the advisor contributes guidance on structure.

She names the executor in the request's top-level `model`, for example `claude-sonnet-5`, and names the advisor inside the tool definition:

```json
{"type": "advisor_20260301", "name": "advisor", "model": "claude-opus-5-5"}
```